Only meeting status changes matter to an engineer at a call-center software firm, and she wonders whether her Zoom listener class can skip the other notifications. It cannot: the zoom-meeting-sdk-windows skill says a class implementing `IMeetingServiceEvent` in the Zoom Meeting SDK for Windows must implement all 9 pure virtual methods. She writes her logic in `onMeetingStatusChanged` and, as the skill's example does, gives the other eight empty bodies.

```cpp
void onMeetingStatusChanged(MeetingStatus status, int iResult) override { /* her logic */ }
void onMeetingStatisticsWarningNotification(StatisticsWarningType type) override {}
void onMeetingParameterNotification(const MeetingParameter* param) override {}
void onSuspendParticipantsActivities() override {}
void onAICompanionActiveChangeNotice(bool isActive) override {}
void onMeetingTopicChanged(const zchar_t* sTopic) override {}
void onMeetingFullToWatchLiveStream(const zchar_t* sLiveStreamUrl) override {}
void onUserNetworkStatusChanged(MeetingComponentType type, ConnectionQuality level, unsigned int userId, bool uplink) override {}
#if defined(WIN32)
void onAppSignalPanelUpdated(IMeetingAppSignalHandler* pHandler) override {}
#endif
```

The ninth, `onAppSignalPanelUpdated`, sits inside an `#if defined(WIN32)` guard.